**How to prepare for Windows-MCP**

Windows-MCP is a plugin in the Claude marketplace, described there as an MCP server that enables Claude to interact with the Windows operating system. These steps cover what its listing says is needed and what comes with it.

**1. Check the Python version.** The minimum requirement is Python 3.13+, meaning version 3.13 or later.

**2. Install the UV package manager.** UV is the second of the two minimum requirements. The listing gives this install command:

```
curl -LsSf https://astral.sh/uv/install.sh | sh
```

**3. Open the marketplace page.** The listing is at claude.com/marketplace/plugins/windows-mcp and carries an "Add to Claude" link.

**4. Review the tools.** The server provides 18 of them: App, PowerShell, FileSystem, Screenshot, Snapshot, Click, Type, Scroll, Move, Shortcut, Wait, Scrape, MultiSelect, MultiEdit, Clipboard, Process, Notification and Registry.

**5. Read the code if needed.** Windows-MCP is open source, and its full source code is available under the MIT license. The listing calls the project lightweight and says that its dependencies are minimal.